**If Claude checks my reserve workbook, is it the one approving the numbers?**

It is not. In Claude Academy's reserve review workflow, which begins in Claude Cowork, Claude's part is to validate the workbook's formulas and flag anomalies, such as development factors or tail assumptions that look off against the prior period. Signing off on the reserves stays with you.

The example prompt for a Q1 Personal Auto BI review is written to keep that order. After listing the steps, it closes with this line:

```text
Show me the flags before I touch anything.
```

Ending your own request the same way means you read the list of flags first and decide what to do about each one before anything in the workbook changes.